Claude Code asks for the developer's approval before making any file changes, according to Anthropic's article "What are the key benefits of transitioning to agentic coding for software development?" The tool runs in the terminal or IDE with full access to read and modify a codebase. Anthropic gives the approval step as the reason the developer maintains full control while using it.